**Q: Six teams will be editing our commerce agent. Shouldn't each business unit get its own subagent so they stay isolated?**

Anthropic's guide to the anatomy of effective commerce agents (September 2026) calls that the tempting fix and recommends against it for quality reasons. It does acknowledge the underlying problem. Unlike a service, an agent has no strict module boundary protecting the other teams, so a change made by the pricing team shares a context window with checkout. In place of one subagent per business unit, the guide outlines a process for de-risking multi-team collaboration: ownership follows the systems, each change ships with its eval cases and CI runs a set chosen for it, and the agent sits inside the release calendar.